**Q: Growing from 22 to 30 Standard seats on Claude Team. At $20 each, that's $600 in API credits right away, correct?**

Two corrections are needed. First, a Team plan pools the API credits for all seats into one monthly balance capped at $500 USD, and the cap holds as seats change. Your 22 Standard seats yield $440 USD, and 30 would yield $500 USD, not $600 USD.

Second, the increase isn't immediate. Seats you add count from the next billing month's credit, since each credit is based on the seats on the plan at the start of that billing month.

Shrinking works on its own timing: removed seats stay on the plan until it renews, and the credit might be lower after that.